**Q: Advolve calls itself "AI-native." What did that mean for how it built its system?**

João Sobreira, co-founder of Advolve, tied the label directly to the system's design. In Anthropic's case study on the digital marketing company he said, "Our company is AI-native, so we built our entire system around having a trustworthy AI to handle all of the features we had in mind." The case study adds that Advolve's team saw traditional digital marketing workflows, which span multiple platforms, creative assets and data streams, as needing a fundamentally new approach. Claude is the model Advolve chose as the central orchestrator of that system.